The pods are up and some log lines look encouraging, but a developer at a bike-share operator can't tell whether that counts as success. His fleet-maintenance server is connected to Claude Enterprise through an MCP tunnel installed with Helm, newly routed through a forward proxy.

He lists the gateway pods and filters the tunnel client's log:

```bash
kubectl -n mcp-tunnel get pods -l app.kubernetes.io/component=gateway
kubectl -n mcp-tunnel logs -l app.kubernetes.io/component=gateway -c tunnel-client --prefix --tail=-1 |
  grep -E "relay authenticated|at capacity"
```

The connection check passes when three conditions hold together:

- Each gateway pod shows `2/2` under `READY`.
- The `relay authenticated` lines, which show that Anthropic accepted the connect token, list his route names.
- No `at capacity` line appears.

Output that differs on any of these needs troubleshooting. With a passing result, he goes on to test the tunnel with a tool call.